**The prefix check compares parsed JSON**

The prefix check verifies that the `system`, `tools`, and messages before a returned thinking block match what was there when Claude produced the block. It applies to models with preserved thinking, such as Claude Opus 5.6, on the Claude API and some cloud platforms. The API makes this comparison on parsed JSON, not on the text of the request. As a result, JSON formatting and key order don't count as a change. These two messages differ only in those ways:

```json
{"role": "user", "content": "Hello"}
```

```json
{
  "content": "Hello",
  "role": "user"
}
```